**Making the smallest adjustment that balances a swap**

To balance a swap while keeping existing prices as the starting point, only the gap between the two sides is moved. If an outflow is worth $100 and the inflows total $85, the $15 difference is shared among the inflows according to how many tokens each one holds. This keeps the original pricing as a base and makes the minimum adjustment required. It is the central rule that the tres-asc845-swap-reprice-skill in the TRES Finance plugin for Claude Code applies to each parent transaction.